**Agent config is valid on hosted but won't save on my self-hosted server. What do I check?**

Look for a missing server setting. A self-hosted Claude Managed Agents server leaves MCP servers and web tools off after installation, and two kinds of agent can't be saved until they're set up. One names an MCP server before MCP servers are configured. The other names a web tool and leaves that tool on before web tools are configured.

A successful save doesn't prove the opposite, either. An agent that uses the default toolset runs without web tools when they aren't set up, and you get no error. Configure the features your application uses before creating its agents.